**Elements in a Claude Code mod**

Elements are the building blocks of what a Claude Code mod draws. A mod is a plugin directory whose hooks module exports `register(on, options)`, and its `ui.render` hook returns a tree made of elements such as `Box`, `Text`, `Button`, `Code`, `Input`, `Select`, and `Svg`. Each element takes props. To see them, search the mods type declarations for the element's name followed by `Props`, such as `ButtonProps`. Support for props varies by app, and the VS Code extension ignores several of them.